**How to make a first request for a Managed Agents agent with built-in tools**

The built-in tools of Claude Managed Agents (shell, file and web tools that Claude calls on its own during a session) are called the agent toolset. These steps prepare a request that uses it.

1. **Confirm the platform.** The Claude API and Claude Platform on AWS both expose the toolset through the Managed Agents API. On both, the status is beta and all models are covered.

2. **Choose a model without looking for a non-beta option.** No model has the agent toolset outside beta. An agent on `claude-opus-5-6` and an agent on `claude-sonnet-5-6` use the same beta feature.

3. **Include the beta header.** The toolset requires this header value:

   ```
   managed-agents-2026-04-01
   ```

   A beta header is how Claude Platform opens experimental features and new model capabilities to you before they join the standard API. The agent toolset is one of those features, so the header is required rather than optional.

4. **Enable the toolset.** Use `agent_toolset_20260401` when you create the agent. All eight tools (`bash`, `read`, `write`, `edit`, `glob`, `grep`, `web_fetch`, `web_search`) are enabled by default once the toolset is in the agent configuration.

Steps 3 and 4 use similar-looking identifiers that do different jobs. `managed-agents-2026-04-01`, with hyphens, is the beta header. `agent_toolset_20260401`, with underscores, names the toolset in the agent configuration.